**Which exception signals a timed-out Claude request in Python?**

Code that sends a non-streaming message and leaves every setting alone has a time limit of 10 minutes on the request. Running past it does not end the matter at once, because the Anthropic Python SDK gives timed-out requests two retries unless configured otherwise. The error class to look for when handling a timeout from the Claude API in Python is `APITimeoutError`.